**Gift records in the Blackbaud connector**

Gift records are the donation data that the Blackbaud connector lets Claude view in Raiser's Edge NXT. They show donation amounts, dates, donors and associated campaigns. Users of the connector in Claude turn to gift records when reviewing donor engagement, preparing acknowledgments and analyzing giving patterns.